Before launching a genealogy site's letter-transcription helper, its founder drafts an email asking to be started on the biggest plan. He is used to hosting providers that show several plan sizes at signup, and he expects the Claude API to offer the same menu.

The starting level is not something he picks. On the Claude API, limits are organized into usage tiers, and an organization is placed on a tier automatically. Each tier has a spend limit (the maximum monthly cost) and rate limits (the maximum requests and tokens per minute). The first placement is not permanent, since an organization can move to a higher tier over time.

What the founder can do today is read the limits that his organization received. Rate limits appear at `https://platform.claude.com/spending/rate-limits` and spend limits at `https://platform.claude.com/spending/spend-limits`. If those numbers are too small for launch, he can request higher limits.